An earlier backup can be replaced if you reuse its file name, since the `age` encryption tool overwrites files that already exist. When you dump the database ahead of an upgrade of self-hosted Claude Managed Agents, on Kubernetes or Docker Compose, pick an output name that isn't in use. The backup commands build the name from the old release's number, which appears in the name of the archive you installed from, and give it to `age` as `-o cma_server-<old-version>.dump.age`.